**Word-by-word writing and how Claude thinks**

After hearing that AI produces text a single word at a time, a freelance translator drew a conclusion about Claude: it must also consider nothing more than one word at a time. That worries him, since word-for-word thinking is the habit he trains out of junior translators.

His conclusion merges two separate things. An AI model like Claude writes its response one word at a time, but it does not think one word at a time. The word-by-word description is true of the writing and does not carry over to the thinking. Claude Academy makes this distinction in its video tutorial "What happens when you talk to AI?", which covers the prediction process behind AI outputs. The translator can watch it in 5 minutes at https://academy.claude.com/tutorials/what-happens-when-you-talk-to-ai.